A tabletop game master bot runs campaigns that stretch over hundreds of turns. The developer wants to swap the early chapters for a short recap while the server keeps holding the conversation.

Message threads, the Claude Messages API beta enabled with `message-threads-2026-08-12`, are append-only, so earlier turns can't be replaced by a summary. Compaction on demand is also unavailable: a request with `thread` that sets the `compaction` parameter returns a 400.

The way to shorten the campaign is a fresh thread. The developer's own code writes the recap, then sends it as an ordinary message in a new request with `"thread": {"type": "create"}`. That create request includes `system` and `tools` again, because continue requests can't send them. Play then continues from the new response's `id`.